**Q: Has anyone outside Anthropic tried to break auto mode in Claude Code?**

Yes. Anthropic worked with Apollo Research, a UK-based AI safety startup, on a two-week red-teaming pilot, meaning a deliberate effort to find where a safeguard fails. The target was auto mode, the Claude Code setting that routes each tool call through a classifier instead of showing a permission prompt. Apollo injected synthetic attacks into real coding trajectories. The work spanned three datasets, which covered broad failures, data exfiltration, and safety-related threats. Anthropic described the pilot in its August 7, 2026 announcement that auto mode would become the Claude Code default for Pro, Max, Ultra, and Team plans.